**Q: For an authenticated outbound call from a Managed Agents session to work, how many places need the domain? A teammate says one entry on the credential is enough.**

Two places, so your teammate's setup is incomplete. On an `environment_variable` vault credential, `networking.allowed_hosts` only determines which requests have the real secret substituted in. It grants no permission to connect. Whether the agent can reach the domain is decided at the environment level.

A secret-substituted request succeeds only when both the credential and the environment include the domain. Each level can include it either through `unrestricted` networking or through an explicit `allowed_hosts` entry. Vaults in Claude Managed Agents are a beta feature using the header `managed-agents-2026-04-01`.